`disableDirectMcpSkills` is a Boolean Claude Code setting, valid only in managed settings, that turns skills from MCP servers on or off for an organization. It covers every MCP server except claude.ai connectors. Connector skills are controlled separately by an Owner, through the **Skills over MCP** switch in Organization settings > Connectors (https://claude.ai/admin-settings/connectors). Skills from MCP servers require Claude Code v2.1.331 or later, or v2.1.347 or later for connectors.